**Q: I assumed that any plugin marketplace Claude Code lets me add has been checked by Anthropic first. That's right, isn't it?**

No, that assumption is mistaken. Third-party marketplaces, meaning plugin catalogs that authors publish in their own repositories, get no review from Anthropic. Being able to add one with `/plugin marketplace add <owner>/<repo>` in a Claude Code session doesn't signal that Anthropic has looked at it.

Before you add such a marketplace, read the Claude Code guidance titled "Plugin security and trust". It explains what a plugin is able to do on your machine and how you can review a plugin yourself ahead of installing it. Do that reading first, then add the marketplace.